Thinking that a summary needs no persona or tools, the author of a bicycle-repair chatbot assembles a slim request: tidied-up messages, no system prompt, thinking left off.

On-demand compaction on the Claude API (beta `compact-2026-09-04`) is built differently. The starting point is a request the chatbot already sent. The compaction request carries exactly its `messages`, runs on the conversation's model, and keeps the conversation's `system`, `tools` and `thinking` settings. It adds this field and a `max_tokens` large enough for a summary:

```json
"compaction": {"type": "summarize"}
```

A few fields are left out because the API rejects them here: `output_config.format`, `stop_sequences`, a `tool_choice` of type `any` or `tool`, and `output_config.task_budget.remaining`.

The `compact-2026-09-04` beta header goes on the compaction request. It also goes on every later request that carries the resulting `compaction` block.